An HR software team wants a Monday morning digest showing who recently joined their company's Claude Enterprise (claude.ai) organization. Right now someone copies names out of the settings screen by hand.

The Claude Enterprise Admin API, which manages an organization's people programmatically, can produce that list. `GET /v1/organizations/users` returns the organization's members with the most recently added first, so newcomers sit at the top and no sorting is needed. The request needs an Enterprise Admin API key that holds the `read:members` scope.

With `ANTHROPIC_API_KEY` set to that key, the Python SDK call is:

```python
client = anthropic.Anthropic()

users = client.organization.users.list(limit=20)

for user in users:
    print(f"{user.id}: {user.email} ({user.role})")
```

Iterating makes the SDK fetch further pages, so `limit` is the page size and not the total. Each member carries an `added_at` timestamp that the digest can compare against last Monday.